Database calls issued from inside loops produce what is called the N+1 query problem. An Anthropic example from October 6, 2025 removes it in five steps: find the loops that trigger queries, pinpoint the ORM (object-relational mapping) patterns responsible, apply eager loading or batch queries, measure the drop in queries and the gain in response time, and generate tests against N+1 regressions. The tool doing this in "Optimize code performance quickly" is Claude Code, which Anthropic says typically finds further options too, including Redis caching for repeated queries or composite indexes on frequently queried columns.